Priya runs IT for an accounting firm whose Claude models are already deployed in Azure, and she wants staff to use them from Excel and Word without going through Anthropic's API. The `/claude-for-msft-365-install:setup` wizard, which configures the Claude Office add-in to call an organization's own cloud, has an Azure AI Foundry path for this.

She needs a Foundry resource with at least one Claude model deployed, plus the resource name. That name is the subdomain of the endpoint URL: `contoso-foundry` comes from `https://contoso-foundry.services.ai.azure.com`. For the key, she opens the resource in the Azure Portal, goes to **Keys and Endpoint**, and copies **KEY 1**. The wizard captures the two values as `azure_resource_name` and `azure_api_key`. She doesn't have to list models, because the add-in auto-detects which Claude models are deployed in the resource.